A site reliability engineer browsing Anthropic's On-Call Kit repository (anthropics/oncall-kit) wants a compact example of an alert being handled from start to finish. She opens `test-fixtures/corpus/threads/INC-2010.md`, a fictional test fixture written as a short incident-channel thread dated 2026-06-22.

After alerts-bot reports `ci-flaky-test` firing at 08:31, a made-up responder, Priya Shah, takes these steps in order:

1. She scopes the failure rate by pipeline for 6h versus yesterday with `sum(ci.test.failures) by (pipeline)`.
2. She checks the timeline: the releases feed and merges to ci/ paths in the last 2h.
3. She reads one full failure log, "not just the summary."
4. She names the root cause ("flaky auth test, issuer sandbox slow") and the fix ("skip with expiry").
5. At +15m, metrics are back to baseline and she resolves the incident.

The heading marks the thread "FICTIONAL — test fixture," so it records no real outage.